**Q: My understanding is that an overdue item in the legal-clinic plugin's `/deadlines` skill stays flagged until somebody deals with it. Is that so, and how early do warnings start?**

A: That's correct. In Anthropic's claude-for-legal legal-clinic plugin, the `deadlines` skill keeps overdue items flagged until they are explicitly resolved. Warnings come at configurable thresholds, by default 14, 7, 3 and 1 days before the due date. They don't surface on their own, because the plugin has no scheduled behavior. They appear when `/deadlines` is invoked, or `/status`, which routes to it for deadline checks. When students change over, handoffs via `/semester-handoff` carry the deadline list forward to the next student. The skill explains its calibration by the stakes: the supervising attorney is on the hook if a deadline is missed.